Someone who wants to build automations across hundreds of apps, and manage them afterward, from Claude can look to Celigo's entry in the Claude marketplace on claude.com. That entry is the Celigo connector, which carries an "Add to Claude" link and comes from the company that offers the integrator.io platform.